A long investigation of a paused agent carries a risk for its files on self-hosted Claude Managed Agents. While the agent stays paused, its sessions can go on accumulating idle time. When the agent is finally unpaused, any session that has passed the allowed amount can have its `/workspace` volume deleted soon afterward. That allowed amount is the idle limit, and resetting each session's idle time belongs on the list of checks to make before unpausing.